**I'm writing a helper that chunks big jobs before sending them to Claude's batch endpoint. Is counting requests enough to decide where to cut?**

Counting alone misses one of the two ceilings. A single batch in the Message Batches API accepts up to 100,000 requests or 256 MB, and a job that exceeds either figure has to be divided among several batches.

Have your helper track the number of requests and the accumulated size together, and start a new batch before either limit would be crossed. Which one you reach first depends on the workload. With 150,000 one-line prompts, the request count forces at least two batches. With 5,000 requests that each carry about 100 KB of text, roughly 500 MB in total, the count is far under the cap and the size limit forces the split.